The Claude customer case study on Vega, an agentic cyber defense company, describes a coverage problem in large enterprises. Ingesting all security data into a security information and event management (SIEM) platform is often too complex and cost-prohibitive, so teams typically ingest only the fraction they can afford, and the rest becomes a blind spot. Eli Rozen, Vega's Co-founder and CTO, tied this to AI: "AI agents are only as effective as the data they can access, and most security architectures are either too fragmented or too slow to support agentic cyber defense at scale."